The Zoom classic OAuth scopes `webinar:read` and `webinar:read:admin` are both associated with these read APIs for webinars: List webinars, Get a webinar, Get webinar's token, List webinar registrants, Get a webinar registrant, List registration questions, List panelists, List a webinar's polls, Get a webinar poll, Get a webinar survey, List webinar templates, Get webinar's session branding, Get webinar tracking sources and Get live stream details. The mapping comes from the classic scopes reference of the partner-built Zoom plugin in Anthropic's knowledge-work-plugins repository.